Picture a search agent that runs several lookups and needs only a few matching entries from them. The raw results don't all have to pass through Claude's context: Claude can make the calls from code and let just the filtered outcome in. On agentic search benchmarks, the reported effect is a higher score with input tokens down by 24%. The Claude API feature that enables this is programmatic tool calling.